**Q: I have a long style guide and want a skill that holds knowledge rather than steps to run. Does create-cowork-plugin show what that looks like?**

The `coding-standards` sample in the `code-quality` template does. That template belongs to the create-cowork-plugin skill in Anthropic's knowledge-work-plugins repository. The sample's description begins "This skill should be used when the user asks about...", and its frontmatter includes `metadata` with a `version`:

```yaml
---
name: coding-standards
description: >
  This skill should be used when the user asks about "coding standards",
  "style guide", "naming conventions", "code formatting rules", or needs
  guidance on project-specific code quality expectations.
metadata:
  version: "0.1.0"
---
```

The body lists core rules, such as "Prefer const over let; avoid var", and an import order. The complete style rules by language sit in `references/style-rules.md`, which the skill points to under "Additional Resources".